**Stewdio plugin for Claude: how many tools, and what are they called?**

Eighteen. The Stewdio listing in the Claude marketplace names these tools, in alphabetical order:

- `capture`
- `create_assets`
- `create_comment`
- `create_file`
- `delete_asset`
- `delete_file`
- `edit_xml`
- `list_assets`
- `list_comment_threads`
- `list_files`
- `open_stewdio`
- `read_documentation`
- `read_xml`
- `rename_asset`
- `rename_file`
- `resolve_comment_thread`
- `send_feedback`
- `write_xml`

Stewdio is a plugin for creating motion graphics, brand assets and animations by describing them to Claude. Note the exact spelling of the asset tools: `create_assets` and `list_assets` are plural, while `rename_asset` and `delete_asset` are singular.